Metrics tracked across time are part of what an MCP (Model Context Protocol) client can reach in the Conviso Platform. One tool, `get_mttr_over_time`, takes its name from MTTR over time, and another, `get_overall_risk_score_history`, from the overall risk score's history. A date tool called `get_today_date` is listed with them. The three are included in the Conviso MCP Server, a plugin found in the Claude marketplace.